Suppose a connector is already live in the Claude directory with one sign-in method, such as Dynamic Client Registration, and its developer now wants Anthropic to hold an OAuth client ID and secret instead. That switch needs Anthropic's involvement, and the change gets saved only once Anthropic has confirmed. The request states the name of the listing and the exact URLs of its MCP server, and it leaves the secret out. Requests to switch a published listing to Anthropic-held client credentials go by email to `directory@anthropic.com`.